**"High-Frequency Endpoint Mistake" in the Zoom plugin**

"High-Frequency Endpoint Mistake" is a heading on the OAuth troubleshooting page of the Zoom plugin, a partner-built Claude plugin in Anthropic's knowledge-work-plugins GitHub repository. It flags calling the wrong Zoom OAuth endpoint as a mistake that happens often. The page names a symptom and a check in these words: "If token calls return HTML or 404, check that you are not calling `/oauth/token`." The token exchange address it tells developers to use is written out in full:

```
https://zoom.us/oauth/token
```